**Q: Do I call sub-agents from my own code the same way I call the main agent?**

You define both, but you invoke only one. In the Claude Agent SDK for Python, you define the main agent through `ClaudeAgentOptions` and invoke it yourself with `client.query()`. Its output streams to you. A sub-agent is also defined by you, through `AgentDefinition`, yet the caller is the main agent, which uses the `Task` tool:

```python
Task(subagent_type="researcher", prompt="...")
```

What comes back differs too. The sub-agent's result is a single message returned to the main agent, with no stream to you. The main agent is the one you are talking to, and the sub-agents are its workers.